**The selection box in Claude's Recents list**

The selection box is the control that marks a conversation for bulk deletion in the Claude app's Recents list, which is opened through "View all". It shows up when the pointer hovers over a conversation. Checking it adds that conversation to the group that the "Delete Selected" button removes, so the user repeats the hover and check for each conversation that should go.